A regression test at a recipe-planning startup compares the function description that Mei's code sent mid-conversation with the copy that later shows up in the conversation summary. The test fails on one difference: the caching setting is gone. Mei considers patching it back in.

The difference is expected. Under the compact-2026-09-04 beta of the Claude API's Messages API (`POST /v1/messages`), a `compaction` block summarizes earlier messages, and its `tool_changes` can report a tool by value as a `tool_definition` object. The `definition` field is the tool's definition as it was sent, in the form of a `tools` entry, without `cache_control`. It is to be sent back unchanged with the block, so Mei should not reinsert anything.

```json
{
  "type": "tool_definition",
  "definition": {
    "name": "scale_recipe",
    "input_schema": {"type": "object"}
  }
}
```

She updates the test to ignore `cache_control` when comparing.